**Does turning on skill scanning touch anything besides skills and plugins? I'm wondering about Claude's memory in particular.**

It does affect memory, starting with Claude Desktop 20.12914.0. In Claude Desktop on third-party (3P), `skillScanningEnabled` is the setting that turns on skill scanning, the check that looks for malicious content in skills that users add and plugins that they upload. In version 20.12914.0 or later, while `skillScanningEnabled` is `true`, Claude also declines to save any memory note that a model couldn't check. If a note fails to save while the setting is on, this rule is one possible cause.